**Q: I'm fairly sure the growth-pulse skill keeps open CRM deals out of the revenue line. Is that so?**

Yes. The growth-pulse skill in Anthropic's small-business plugin warns Claude against reporting CRM deal value as revenue. Weighted pipeline is a forecast, and when it appears next to real revenue in the same format it reads as money in the bank.

The skill's bad example shows "Revenue — USD 214,000", where USD 86,000 is invoices and USD 128,000 is open pipeline. Its good example separates them:

```
Revenue — USD 86,400 (invoiced)
Pipeline — USD 128,000 open, weighted USD 41,000 (forecast, not booked)
```

Claude is told to label the forecast every time, because owners plan hiring off these numbers.